While cleaning up a configuration file for a library's book-tagging service, a developer sees four Claude Haiku IDs in an allowlist and can't tell which ones are safe to keep: `claude-haiku-5-5`, `claude-haiku-4-5-20251001`, `claude-3-5-haiku-20241022` and `claude-3-haiku-20240307`. The service calls the Claude API.

Two of them are Active, which means fully supported and recommended for use. `claude-haiku-5-5` has a tentative retirement date not sooner than October 7, 2027, and `claude-haiku-4-5-20251001` has one not sooner than October 15, 2026. Neither has a deprecation date. The other two IDs are Retired, so requests to them fail, and they can come off the list.

Between the two Active models, `claude-haiku-5-5` has the later floor by nearly a year. Both dates are earliest-possible dates that apply to Anthropic-operated platforms. On partner-operated platforms such as Amazon Bedrock, status and dates can differ.